A normal-looking reply from the Claude API says nothing about whether the request was attributed to your end customer, since the reply never echoes the user profile ID. Two failures can hide behind that success. Your code may have a path that omits the `uprof_` ID, or an intermediate proxy or gateway may strip the header that carries it, `anthropic-user-profile-id`.